Marking tool results as cacheable in Ruby, with the Claude SDK's beta tool runner, comes down to one assignment guarded by three checks. The last entry of `runner.params[:messages]` must have `:role` equal to `:user`, its `:content` must be an Array, and the block's `:type` must be `:tool_result`.

```ruby
last = runner.params[:messages].last
if last && last[:role] == :user && last[:content].is_a?(Array)
  last[:content].each do |block|
    block[:cache_control] = {type: "ephemeral"} if block[:type] == :tool_result
  end
end
```

This snippet sits inside a loop that stops on a nil message or when `message.stop_reason != :tool_use`, and whose iterations begin with `message = runner.next_message`.